Citations, the Claude API feature that returns the document passages supporting Claude's claims, is eligible for zero data retention (ZDR). That eligibility carries a condition: restrictions apply to Covered Models. The full data handling status of the feature on the `/v1/messages` endpoint is therefore "eligible, with restrictions for Covered Models" rather than eligible without qualification.